**Q: We're going to use a self-hosted sandbox with Claude Managed Agents, so command output never leaves our network, correct?**

That's a mistaken assumption. With self-hosted sandboxes (beta), the tools execute on your infrastructure, but Claude still runs on Anthropic's side. Tool inputs and outputs continue to flow to Managed Agents at Anthropic, because the model has to receive each result to work out what to do next. If the agent runs a command on your host, that command's output is posted back.

Skills and memory stores are also kept by Anthropic. Your environment worker, the process you run to serve the environment's queue, downloads them when it claims a session, so your sandbox holds a copy for that session.